**Hunting for the right room on Discord**

Kenji has just finished pairing his Model Context Protocol (MCP) client with another company's authorization server. He scrolls through the MCP Contributors Discord looking for a channel dedicated to that kind of test, and also wonders where the notes from the last meeting went.

No such dedicated channel exists. The MCP Authorization Interest Group keeps every authorization discussion in one channel, `#auth-ig`, and separates subjects with one thread per topic. A thread might be about a SEP number, a draft name or a deployment pairing like Kenji's, so he should open or join one there. For meeting agendas and notes, he looks in the channel's agenda thread for that call. A link is also cross-posted to GitHub Discussions at `https://github.com/modelcontextprotocol/modelcontextprotocol/discussions`, as the group governance rules require.